Claude API rate limits went up on June 26, 2026, and the increase brought three model families into line. Claude Sonnet and Claude Haiku limits were made to match those of Claude Opus, and the match held at every usage tier. Developers received the new limits without taking any action.